Before a sales call, a rep typically wants background on the account, information about who will be attending and a plan for what to cover. Claude Cowork can assemble the account context, attendee research and suggested agenda through a skill in its Sales plugin, provided that plugin is available, which can be up to an admin who manages plugins. The skill for this preparation is `/call-prep`.